**How do I pick a JPEG or WebP quality level for Claude?**

*Give me the magic number. I want lower latency on Claude API image calls to Claude Opus 5.6.*

Find the level by looking at the output. Inspect the actual images your code sends to the API and confirm that the compression suits the task, for example that any text is still readable.

The tradeoff runs like this. A lossy format, meaning JPEG or WebP in lossy mode, makes requests smaller, which can reduce latency. It can also introduce artifacts that are detrimental to model performance, on Claude Opus 5.6 as on other Claude models. The risk is greater when an image goes through multiple compression passes, so check the final file, not the original you started with.